Two problems with a finished video have assigned fixes in the UGC video pipeline of the QuickDesign skill. If the generated result is too low-resolution, it is upscaled once the segments have gone through their final concatenation, using `topaz-video-upscale` or `bytedance-video-upscale`. If an already-rendered video needs new captions, the pipeline handles that purely as post-processing with `fal-auto-subtitle`.